**A `post-session` hook after a forced exit on a bare host**

The `post-session` hook of a Claude Code self-hosted runner receives no signal when the runner is force-exited. On a bare host where an init process adopts orphans, a hook that was mid-run therefore finishes on its own, but without supervision. Its timeout budget stops applying, and writing to the closed log pipe can kill it with `SIGPIPE`. A hook that needs to survive a forced exit on such a host should redirect its own output to a file. Self-hosted environments are in public beta on Team and Enterprise plans.